**Q: With discernment-nudge installed, is Claude supposed to tack questions onto its replies by default?**

No. The discernment-nudge skill in Anthropic's anthropics/skills repository states that "Silence is the right default." Its nudge, a short set of follow-up questions that prompt the user to examine an answer, is meant to appear only when two conditions both hold. There has to be something concrete worth reflecting on, and the user must not have already signaled that they have verification covered. Claude is told to leave the nudge off when it would be noise, and also in the case the skill calls worse, when it would override something the user already said.